**Can I test the unexpected-editor alert on any control, using my own account?**

*I'm one of the approved attestation managers, and I want to see the rule fire once.*

Your account won't trigger it, because the Security posture allowlist rule fires on actors outside your list. Choose someone who can attest and who is not on the list. The control matters too: pick one that has no attestation and whose result no one relies on, since the test attestation can change that control's result until it is cleared. Have the person attest to the control, then clear the attestation. Both activities can take a while to reach the Claude Compliance API Activity Feed, so allow time before checking your security information and event management (SIEM) system for the alert.